A marketing-copy tool in Go tries alternative wordings by duplicating a user message and editing the duplicate. Since moving to v2 of the Claude API's Go SDK, the original prompt changes along with the variant.

This follows from the new shape of `MessageParam`, the request message type. In v1 it was a plain struct, and assigning to `duplicate.Content` affected only the copy. In v2 it is a union whose `OfUser` field is a pointer to a `UserMessageParam`. A copied `MessageParam` points at the very same message, so assigning to `duplicate.OfUser.Content` alters the original as well.

The tool can give each variant a message of its own by building a fresh role struct:

```go
duplicate := anthropic.MessageParam{OfUser: &anthropic.UserMessageParam{
	Content: blocks,
}}
```

Here `blocks` holds the variant's content, and the original message keeps its own.